# Worked example: bundling skills into one plugin for Claude for Government

An organization owner at Acme wants to deliver the agency's writing skills together. In Claude for Government, several skills are distributed by bundling them in a plugin. She starts with the smallest valid package, a manifest plus one skill folder:

```text
.claude-plugin/plugin.json
skills/brand-guidelines/SKILL.md
skills/brand-guidelines/palette.csv
```

The manifest is a JSON object:

```json
{"name": "acme-skills", "version": "1.0.0", "description": "Agency writing skills"}
```

`name` and `version` are the required fields, and the short `description` is recommended. `acme-skills` starts with a letter, stays within 64 characters, and uses only permitted characters (lowercase letters, digits, hyphens, underscores). She saves the file as UTF-8 with no byte-order mark.

The frontmatter of `SKILL.md` carries a `description` and a `name` of `brand-guidelines`, matching the folder. `palette.csv` is a reference file beside it. Each further skill gets its own folder under `skills/`, without scripts or binary assets, which the upload rejects.

She reads every skill before adding the package, because for a plugin package the upload checks packaging and not skill content.

On Windows she zips the plugin folder with File Explorer's **Compress to ZIP file**, avoiding the backslash paths that Windows PowerShell 5.1's `Compress-Archive` can write and the upload rejects. The resulting top folder is acceptable, since the plugin holds no stray dot-prefixed files.

She uploads `acme-skills.zip` with the install behavior **Members choose**, which leaves installation to each member. To test, she opens Claude Desktop as a member, installs `acme-skills`, gives Claude a task about brand guidelines, and confirms that Claude uses the skill.